**Troubleshooting: List Connectors returns `too_many_connectors`**

*Applies to:* `GET /v1/organizations/connectors` in the Claude API, which lists an organization's Connectors (remote MCP servers that the organization has added for its members). The Connectors API is in beta and is available to Claude Enterprise organizations only. Claude Platform (Claude Console) organizations and organizations with HIPAA readiness enabled cannot use it.

*Symptom:* The request fails with HTTP status 400.

*Confirm the code:* Read `error.details.error_code` in the response body. List Connectors defines one error code of its own, `too_many_connectors`, and it appears in that field. The endpoint can also return the general HTTP errors of the Claude API, so the status alone does not identify this problem.

*Cause:* Two conditions produce the code.

1. The organization has more connectors than the endpoint can list.
2. The request uses the `enabled` filter, which keeps only connectors whose owner-controlled on/off switch has a given value, and the organization has more connector tool restrictions than the endpoint can filter by.

*What does not work:* Sending the same request again. Retrying will not help under either condition.

*What to do:* Read the error message. It says whether listing without `enabled` will help. If it says that it will, remove the `enabled` query parameter and send the request again. Every returned connector carries its own `enabled` boolean, so you can still separate the connectors that are on from those that are off in your own code. If the message says that dropping the filter will not help, removing the parameter does not solve the error.